**Q: Triage marked an activity red. Am I right that the privacy-legal DPA review can't just come back green without comment?**

You are right. The dpa-review skill in anthropics/claude-for-legal, which reviews Data Processing Agreements (DPAs), carries the severity from an upstream output as a floor. This follows the cross-skill severity floor rule in the `## Shared guardrails` section of `~/.claude/plugins/config/claude-for-legal/privacy-legal/CLAUDE.md`. A processing activity that the triage rated 🔴 cannot be quietly downgraded to 🟢 in the DPA review. The rule does not forbid lowering a rating altogether, but any demotion has to be stated and explained.